**`plugin:<plugin-name>:<server-name>`**

`plugin:<plugin-name>:<server-name>` is the scoped name under which Claude Code registers a Model Context Protocol (MCP) server bundled in a plugin. It identifies the server itself rather than one of its tools, and it goes wherever a configured server name is expected, such as the `server` field of an `mcp_tool` hook. The `database-tools` server in a plugin named `my-plugin` registers as:

```
plugin:my-plugin:database-tools
```